Four bytes per value is the baseline for a Voyage AI embedding. Those bytes hold a 32-bit single-precision number, and this format gives the highest precision and retrieval accuracy. Models that support quantization (conversion to lower-precision formats) can bring storage, memory, and costs down 4x with 8-bit integers or 32x with 1-bit binary values. The baseline is named `float`, the default of the `output_dtype` parameter, so a request that never sets the parameter receives it.